**Retiring an agent with the Go SDK**

*Done with an agent I built on Managed Agents. Is archiving a flag I set through Update, or something else?*

It is a separate method. In Anthropic's Go SDK, you archive a Claude Managed Agents (beta) agent with `client.Beta.Agents.Archive`. Pass the context, the agent's ID and a `BetaAgentArchiveParams` struct, which can be left empty:

```go
_, err = client.Beta.Agents.Archive(ctx, agent.ID, anthropic.BetaAgentArchiveParams{})
if err != nil {
    panic(err)
}
```

The method returns two values. This example discards the first with `_` and checks the error. Here `agent.ID` is the identifier you stored when the agent was created with `client.Beta.Agents.New`, and `err` is assumed to be declared earlier in the function.